An administrator who needs to track a tunnel's expiry dates, handle a compromise or remove a tunnel should first check which product the MCP tunnel belongs to. Those three tasks follow a distinct set of procedures in Claude Enterprise. On Claude Platform, where MCP tunnels are still in research preview, a team can try the feature only after submitting an access request.